**Questions and answers on what Anthropic publishes about Claude Sonnet 5.5**

*Can I read the instructions that Claude Sonnet 5.5 runs with in the Claude apps?*

Yes. Claude Sonnet 5.5 uses a system prompt on claude.ai and in the Claude apps, and the text of that prompt is public. It is posted at https://platform.claude.com/docs/en/release-notes/system-prompts/claude-sonnet-5-5.

*Where are the model's safety evaluations reported?*

They appear in the system card, a document that Anthropic hosts on anthropic.com. For Claude Sonnet 5.5 the address is https://www.anthropic.com/document/claude-sonnet-5-5-system-card.

*Does the system card hold anything besides evaluations?*

It does. The card also records the deployment decisions made for Claude Sonnet 5.5, so a reader finds both subjects in one place.

*Are "system prompt" and "system card" two names for one thing?*

No, they share a word and are separate documents. The system prompt page shows prompt text, namely what Claude Sonnet 5.5 uses on claude.ai and the Claude apps. The system card is about safety evaluations and deployment decisions. The hosts differ too: the prompt page is on platform.claude.com and the card is on www.anthropic.com.

*Claude Sonnet 5.5 is a legacy model. Is it still relevant to read these?*

The model, released on September 28, 2026 with the Claude API ID `claude-sonnet-5-5`, remains available under the status Active (legacy). Both documents describe Claude Sonnet 5.5 specifically, as the version in each address shows. Claude Sonnet 5.6 is the current Sonnet model, and developers on Claude Sonnet 5.5 should consider migrating to it.